Marcus manages a landscaping crew and does his office work in the evening. Tonight he owes an email to one long-time customer and a text to five people who asked for estimates. He wants to read every word first and to know afterward that the messages arrived.

The `write-follow-ups` skill in the Lead Follow-Up for GoHighLevel plugin, made by MakeBox and listed in the Claude marketplace, handles this in a fixed order:

1. It writes a reply or follow-up to a lead or customer, as an SMS or email, one or many.
2. It shows the draft for approval.
3. It sends the message from GoHighLevel.
4. It checks delivery.

Since the skill covers both leads and customers, and both formats, Marcus can use it for all six messages. Approval comes before sending, so he sees each one first.